Wedding photographers use a gallery app whose agent tags images by calling an asset server over MCP (Model Context Protocol). The developer, working in TypeScript, never configured any time limit, yet frozen calls reliably come back as errors after roughly sixty seconds. She wants to know what is ending them before she relies on it.

Her agent runs on Claude Managed Agents (beta) with a self-hosted worker that wraps the MCP server. In the TypeScript SDK, when the MCP client has no timeout, the backstop for a hung call is the MCP SDK's default request timeout. It fires after about a minute, and the call then turns into an error tool result. That figure is approximate and applies to TypeScript only; Python and Go workers wait 325 seconds. If a minute is the wrong wait for tagging photos, she should set a timeout on the MCP client herself.